December 16, 2026 (January 8, 2027 for Enterprise) is the date after which work can no longer be opened in the standalone Claude Science app. This applies even to members whose organization blocks adding app work to Claude. Their work remains intact on whichever computer or server ran the app, since nothing gets deleted. Asking an admin to permit the move may resolve the block, but data and compliance configuration keeps that option from a small number of organizations for now.